# FAQ: what is left of Claude Enterprise after a move to Claude Desktop on 3P

Claude Desktop on 3P is the desktop app with inference routed through Amazon Bedrock, Google Cloud's Agent Platform, Microsoft Foundry, or an organization's own LLM gateway.

**Do we have to close our Claude Enterprise organization?**
No. Some work may need to stay, such as work under an access program your cloud provider doesn't support yet, or work by users who need the Claude mobile apps. Keep those seats and make the organization smaller instead of closing it.

**Does removing a user delete their data?**
It does not. The user loses access immediately, while the account and data remain. To delete a removed user's data, contact Anthropic Support.

**Can we clear stored data sooner ourselves?**
You can shorten the custom data retention period, down to a minimum of 30 days. Finish your exports beforehand, since anything outside the new period is scheduled for permanent deletion as soon as you save.

**Will a shorter period clear everything?**
No. It doesn't cover the memory of users you have already removed. Chats inside projects follow the project retention period instead. Artifacts published with a public link aren't deleted.

**Who supports us once we have moved?**
Questions about the inference service go to your cloud provider. Questions about the desktop app and your rollout go to Anthropic.